**I'm picking backgrounds and text colors, and I'd like to match Anthropic's base palette. What hex codes should I use, and what is each one for?**

The brand-guidelines skill in Anthropic's anthropics/skills GitHub repository lists four main colors, each with a role. Dark, `#141413`, serves for primary text and for dark backgrounds. Light, `#faf9f5`, covers light backgrounds and any text placed on a dark one. The two grays have supporting jobs: Mid Gray, `#b0aea5`, is for secondary elements, and Light Gray, `#e8e6dc`, is for subtle backgrounds. Going by those roles, a light page would pair `#141413` text with a `#faf9f5` background, and a dark page would swap the two.